A craft brewery's inventory assistant attaches a batch label to each Claude request so that its own logs can match answers to fermentation tanks. The label comes out of `base64.b64encode`, and the requests went through for months. Since the move to version 1.x of the `anthropic` Python SDK, they fail with an error.

The label's type is the cause. `base64.b64encode` returns `bytes`, and `bytes` values in request headers raise on 1.x. Each such value has to become a string through `.decode()`:

```python
label = base64.b64encode(b"tank-7")  # bytes
client = client.with_options(default_headers={"X-Batch-Label": label.decode()})
```

The brewery's developer should look at every place in the code that supplies headers to the SDK: `default_headers`, `extra_headers` and `with_options(default_headers=...)`. Values that are already strings need no edit.